Bringing an outside website into a tinydot site is a task that Claude's Tinydot marketplace plugin covers with a dedicated slash command. A user who has an external website and wants it imported into one of their tinydot sites runs `/import` for that purpose.